A price-comparison agent reads dozens of retailer listings per session and needs old listings dropped to keep working. Its developer configured the Claude API to clear a little stale content on almost every turn, and cache writes now show up constantly.

Context editing (server-side clearing of old tool uses or thinking) rewrites the cached conversation every time it runs, so frequent small clears keep paying for cache writes. Two adjustments limit the damage. First, raise the trigger until clears become infrequent. Second, set `clear_at_least`, the minimum amount that a clear has to remove. A pass that would remove less is skipped, so a cache write happens only when enough content goes to justify it.

The result is a few large batches in place of a trim each turn. Even tuned this way, context editing is for making room in the window, not for cutting spend.